Your **Anthropic account team** has two roles once the Enterprise Frontier Safeguards (EFS) terms are accepted on Claude Platform on AWS or Claude Models on Google Cloud (Anthropic managed). It tells you the setup steps that are left, and it confirms whether your organization can offer EFS to your customers. Begin the remaining steps only once that confirmation has arrived, even if you already have the steps in hand.